A plant that supplies its schedule export without any routing or changeover data still gets a proposed move, accompanied by a statement that changeover time was left unaccounted for. Adding routing data to the export yields a move that is fully traced. These two outcomes are the first rows of the degradation table, which sets behavior according to the data available, in `reschedule-scope.md`. That file belongs to the daily-production-report skill of Anthropic's Claude for Manufacturing plugin.